A product manager at a security vendor notices that her team keeps lengthening its instructions to an AI model, spelling out how the data is laid out and which values to pull. She asks whether anyone has managed with less. Anthropic's case study on Stairwell reports that other AI models required complex prompting, along with detailed guidance on data structure and the specific fields to extract. For Stairwell, a cybersecurity company, Claude gave better results from simple instructions, according to the case study. Ben Smith, Stairwell's VP of Engineering, named the wording that worked: "The best prompt for Claude was 'Can you summarize this for me?'"